# How to modernize an older agent with the Claude Agent SDK for Python

This procedure suits a Python project that was written for the Claude Code SDK (versions before 0.1.0) and runs its calculator tools in a separate MCP server process. The two changes are independent.

**1. Handle the SDK upgrade.** Version 0.1.0 brought breaking changes and new features. `ClaudeCodeOptions` was renamed to `ClaudeAgentOptions`, so update every import and constructor call. System prompt configuration was merged and settings control became explicit, so review the code that touches either. The same release added programmatic subagents and session forking.

**2. Find the external server entry.** A server running as its own process appears in `mcp_servers` as a named dict that has `"type": "stdio"`, the `"command"` to launch and optional `"args"`:

```python
options = ClaudeAgentOptions(
    mcp_servers={
        "calculator": {
            "type": "stdio",
            "command": "python",
            "args": ["-m", "calculator_server"]
        }
    }
)
```

**3. Replace the dict with a server object.** Import your tool functions, pass them to `create_sdk_mcp_server`, and put the result where the stdio dict was:

```python
from claude_agent_sdk import create_sdk_mcp_server, ClaudeAgentOptions
from my_tools import add, subtract  # Your tool functions

calculator = create_sdk_mcp_server(
    name="calculator",
    tools=[add, subtract]
)

options = ClaudeAgentOptions(
    mcp_servers={"calculator": calculator}
)
```

**4. Run it through `ClaudeSDKClient`.** That client, unlike `query()`, enables custom tools.

After step 3 the calculator is an in-process SDK MCP server, meaning that it runs directly inside your application. You ship a single Python process, you manage no subprocess, and tool calls skip IPC overhead, which improves performance. Debugging gets easier because all the code runs in one process, and the tools gain type safety as direct Python function calls with type hints.